At a hospital's facilities department, one supervisor has 14 people reporting to her while another has two. The department head, Aisha, wants to know whether either number is a problem.

The measure in question is span of control, the number of direct reports a manager has. The org-planning skill in the human-resources plugin, published in Anthropic's knowledge-work-plugins repository, includes it among its healthy org benchmarks. According to the skill, a healthy span of control is 5-8 direct reports, and fewer than 3 or more than 12 is a warning sign.

By those figures both supervisors are flagged: 14 is above 12, and two is below 3. If Aisha split the 16 people evenly, each supervisor would have eight direct reports, which sits at the top of the skill's healthy range.